**The user answered within two minutes, yet nothing was reused**

Yuki's report-writing tool asks Claude for long drafts through the Messages API, and some replies take about four minutes. Users typically respond two minutes after the draft appears. Yuki expected prompt caching to reuse the earlier conversation, but `cache_read_input_tokens`, the count of tokens read from the cache, dropped.

The clock starts earlier than she thought. The cache expires five minutes after the start of the most recent request that used it, not five minutes after the reply finishes. If Claude takes four minutes to reply, the user has only one minute left to send the next message.

When users often need more time, Yuki can add `"ttl": "1h"` to `cache_control` for a one-hour cache. Writing to it costs twice as much as normal input, so it saves money only if at least two later requests read the cached text.